A protein engineer already has one program for generating binder shapes running on her workstation and asks whether that is enough to start a campaign.

For the Binder Gauntlet workflow in Anthropic's `anthropics/life-sciences` repository, it is not. The guide requires at least two backbone generators. The choices are RFdiffusion or a successor (RFdiffusion3, RFD4-Proteina), BindCraft, PXDesign, BoltzGen, Proteina-Complexa, the ESM cookbook's gradient-guided binder design through ESMFold2, or another open de novo binder generator that her group trusts. The last option means that the named list is not closed, so a trusted open generator can count toward the two.

She also needs a separate tool for sequence design. For that step the guide names ProteinMPNN or SolubleMPNN (the LigandMPNN code base). All of these are installed before the session starts.